Does a Ruby process have to be stopped and started again to use a fresh sign-in token? It doesn't. The Anthropic Ruby SDK reads the renewed access token on its next request to the Claude API, so an application that relies on an `ant auth login` sign-in continues once the token has been renewed from a shell:

```bash
ant auth print-credentials --access-token > /dev/null
```

Watch for a warning from this command. If it reports that the token couldn't be renewed, the remedy is a new sign-in with `ant auth login`.